**"Always allow" in Desktop, IDE and SDK hosts**

"Always allow" is a permission choice that Claude Code presents in Desktop, IDE and SDK hosts. Claude Code 2.1.325 (November 13, 2026) narrowed it: a rule alone was from then on offered only when saving that rule would allow the same command again. One consequence is that a scheduled task which had depended on such a rule can now end up waiting for you.